**Q: I recall that EU users who took the Claude Pro trial from Anthropic's Excel and PowerPoint webinar page had a 14-day withdrawal right but could lose it. Do I have that right?**

Yes. Under the free trial offer on the page for Anthropic's webinar "Best Practices: Claude for Excel and Claude for PowerPoint," users in the EU/EEA had the right to withdraw from the contract within 14 days of subscribing without giving any reason. The terms attached a condition. By starting the free trial and accessing Claude Pro, users consented to immediate performance of the service. They also acknowledged that they would lose the right of withdrawal once they had fully accessed the digital content during the withdrawal period.